Deciding whether a Claude Enterprise member is unlimited or limited to included usage requires the member's effective row in the Spend Limits API, the resolved limit listed at `GET /v1/organizations/spend_limits/effective`. A configured row cannot settle the question. When a configured spend limit is fetched by ID, a `null` amount carries a narrower meaning, which is just the absence of a numeric limit. That narrower reading applies to the `amount` returned by `GET /v1/organizations/spend_limits/{id}`.